**Do I read the migration guide for the Claude model I'm leaving or the one I'm moving to?**

Read the one for the model you're moving to. Claude Platform organizes migration guidance per model, and the guide that applies is the one for the target model. Finding it takes two steps. First open the Migration Guide page, which lists the per-model guides:

```bash
curl https://platform.claude.com/docs/en/about-claude/models/migration-guide.md
```

Then pick your target model from that list and fetch its guide. If an agent is doing the lookup for you, make sure it takes the second step and retrieves the target model's guide after reading the list.